**Q: My coordinator delegates to a worker agent that we edit often. How do I make the reference keep up with the worker's new versions in the Anthropic Terraform provider?**

Set `version` to the worker's own `version` attribute. In the `anthropic_beta_agent` resource, the block `multiagent.coordinator.agents.agent` takes `id`, the agent ID, and an optional `version`, the specific agent version to use, which must be at least 1 if specified. An agent's read-only `version` starts at 1 and increments when the agent is modified. With a worker resource named `worker`, the coordinator's configuration is:

```terraform
multiagent = {
  coordinator = {
    agents = [{
      agent = {
        id      = anthropic_beta_agent.worker.id
        version = anthropic_beta_agent.worker.version
      }
    }]
  }
}
```